**Q: I've had Claude Code open in my terminal all afternoon and just enabled a plugin on claude.ai. I assumed the terminal would notice live, but nothing has arrived. Is the sync broken?**

Probably not, since the terminal sync isn't continuous. Claude Code syncs plugins from your claude.ai account once per start, in the background. A plugin that you turn on for your account while a terminal session is running gets downloaded the next time you start Claude Code. The same holds in reverse: a plugin you turn off on claude.ai mid-session is removed at the next start. Exit and launch Claude Code again to trigger the sync. Terminal syncing requires Claude Code v2.1.273 or later and a sign-in with your claude.ai account.